Festival booking opens in spring, and an events company flips its venue-research agent's batch mode back on with the smallest possible update:

```json
{"multiagent": {"type": "multiagent_20261001", "workflows": {"type": "enabled"}}}
```

The developer expects the specialist agents chosen last year to come back along with it. In Claude Managed Agents (beta), that expectation is wrong. An `agents.update()` normally merges into a stored `multiagent_20261001` block, but a member sent with a `type` other than the stored one is replaced whole. Moving `workflows` from `disabled` to `enabled` is such a change.

The re-enabling update should therefore carry the member's `inline_agents` and `predefined_agents` with it, with the list complete. If `workflows.predefined_agents` ends up with no list, the workflow defines every agent it runs. Sessions that already exist keep the setting they copied at creation.